**Seeing where a dashboard figure comes from**

How do this week's signups compare with last month's? Anthropic offers this as the kind of fast, exploratory question its dashboard feature handles well. A user who wants to check a result has three aids: a click on any number displays its underlying query, Claude can be asked for an explanation, and each chart carries the time of its latest data refresh. These belong to Claude Dashboards, which entered beta on October 8, 2026.